Get Chat Project Usage and Get Project Usage, the Claude Enterprise Analytics API endpoints used to find claude.ai project names, return their results in pages. Each response has a `next_page` value. Repeat the request with the `page` parameter set to that value, and stop when `next_page` comes back as `null`. The SDK can handle this loop, and so can the `ant` CLI.